**Q: How do I pair the start of a Claude account migration with its outcome in the Compliance API? I figured a retry reuses the ID, so I could group all attempts by it.**

Pair them on `account_migration_id`, a tagged ID such as `amig_...`, but a retry does not reuse it. In `GET /v1/compliance/activities`, the ID on `account_migration_started` also appears on the `account_migration_completed` or `account_migration_failed` activity that closes the migration, when a closing activity is recorded.

Your join has to allow for gaps in both directions: a start may have no recorded closing activity, and a failed migration may have no recorded start. A later retry counts as a new migration with its own ID, so one ID covers one attempt to move a personal account into the organization.